**Q: I put a deny hook on `.env` in my Claude Agent SDK agent with the matcher `Write|Edit`. That file is now safe from any modification by Claude, correct?**

Not entirely. A matcher is the pattern that the SDK tests against the event's target, here the tool name, and `Write|Edit` limits the hook to the Write and Edit tools. If Claude writes `.env` with a Bash command, the hook doesn't run, so it has no chance to deny the change. To block Bash writes to a file, use the sandbox configuration of the Python or TypeScript SDK. That option applies only where the sandbox runs. Your hook still covers Write and Edit calls to the paths its check recognizes.